# Worked example: choosing a Go SDK version for long conversations

A developer maintains a Go chat backend on version 1.8.0 of the Anthropic Go SDK (anthropic-sdk-go). Conversations with Claude run long, so the wish list centers on caching and context. The method is to find the release behind each item and keep the highest number.

**Item 1: the `context-1m-2025-08-07` beta.** Version 1.9.0 added this beta on 2025-08-12. Running minimum: 1.9.0.

**Item 2: cache control with a 1 hour TTL (time to live).** Version 1.10.0 made it generally available on 2025-09-02. Running minimum: 1.10.0.

**Item 3: context management.** These features arrived in 1.13.0 on 2025-09-29. The ability to clear thinking as part of context management came a month later, in 1.16.0 on 2025-10-29, and the developer wants it. Agent skills, added in 1.15.0 on 2025-10-28, fall inside that range. Running minimum: 1.16.0.

**Item 4: autocompaction.** It was part of 1.19.0 (2025-11-24), a release that also added Claude Opus 4.5, Effort, advanced tool use features and Computer Use v5. Running minimum: 1.19.0.

**Item 5: automatic caching.** Top-level cache control was added in 1.26.0 on 2026-02-19, in the same release as `BetaToolRunner`, the helper for automatic tool use loops.

**Result.** The full list requires 1.26.0 or later. Dropping automatic caching lowers the requirement to 1.19.0. The two caching items are distinct and more than five months apart: 1.10.0 covered the 1 hour TTL, while 1.26.0 covered top-level cache control.